**Q: We have an internal workflow that nothing in Claude Desktop's public extension directory covers. We built our own extension for it. How does it get into our organization?**

Custom desktop extension uploads exist for this situation: they let Team and Enterprise organizations use their own workflows that the public directory doesn't offer. A desktop extension is a local MCP (Model Context Protocol) server packaged as an .mcpb file. Once yours is built, an Owner or Primary Owner adds it from inside Claude Desktop. They open Settings > Extensions, click "Advanced settings" to reach the Extension Developer section, click "Install Extension…", and select the .mcpb file. The prompts that follow handle installing and configuring the extension.